A wildcard entry in Claude Code's `sandbox.filesystem.denyRead`, the list of paths that sandboxed commands can't read, covers more than plain files. If the pattern matches a directory, Claude Code also blocks reads of that directory's contents. With the entry below, a directory named `.env` under the home directory is blocked along with the files it holds.

```json
{
  "sandbox": {
    "filesystem": {
      "denyRead": ["~/**/.env"]
    }
  }
}
```